Students who check their career progress every week need one scannable page of what to do next: how their target roles compare against current skills, which projects to build and when, milestones for each semester, whom to network with, what to study, and which nearby resources can help. Claude can gather all of that into a single DOCX planner built for weekly review. Claude Academy's career planning use case calls this document the Career Action Tracker.